The trial run of an AI rewrite used more tokens than a DevOps engineer expected, and he wants to bring that down before the full codebase goes through. According to Anthropic's article "How to prepare for AI-driven code modernization projects" (September 23, 2026), measurements from the pilot on a small part of the codebase show where to optimize the agentic workflow for cost. He should find the parts of the workflow that consumed the most tokens and consider how to make them more efficient. Compute-heavy verification signals should move behind cheaper gates, so they run only once easier checks have passed. The authors add that if Claude is given access to both the workflow and the pilot data, it can do much of this analysis with the team.